A municipal library's catalog assistant is two days from launch. Its developer has marked the long system prompt with `cache_control` so that Claude API prompt caching can reuse that prefix, but no patron has used the assistant yet, and there are no past responses whose usage she could inspect.

A cache probe fills that gap. It is a scratch script, written for the project's own stack, that picks one representative request and sends it twice, byte-identical both times. She then compares the usage that the two responses report. Caching is verified from usage rather than from code review, and the probe produces usage where none existed. If the second response's `cache_read_input_tokens` is zero, the repeat read nothing from the cache. Both calls spend real tokens and may execute the project's tools, so a request whose tools mutate state belongs in a scratch environment.